**Q: Our laptops updated Claude Desktop around November 20 and SSH sessions to our dev servers stopped starting. We install Claude Code on those servers ourselves. What did we miss?**

Check which Claude Code version is on the servers. Claude Desktop v6.28899.6 (2026-11-20) bundled Claude Code 2.1.330 and changed the version that SSH hosts needed to 2.1.330. Administrators who installed Claude Code on their SSH hosts themselves, or served it from their own mirror, had to add 2.1.330 there before computers took the update. Until it was added, updated computers couldn't start SSH sessions on those hosts and might not reach sessions that were already running. For computers on v6.28899.6, the fix is to add Claude Code 2.1.330 to each host or to your mirror.